No message shows up in Slack when an agent runs the sample notification tool from Anthropic's agent-sdk-workshop, and that is by design. What comes back is a line of text describing the post that would have happened, built from this Python string:

```python
f"[MOCK] Would have posted to #{channel}:\n{message}"
```

Real delivery requires the function body to call the Slack API, which is how it would work in production. The mocked Agent SDK tool in question is `send_slack_message`.